**What comes first when leaving Claude Opus 5 or Claude Opus 4.8?**

For some organizations the opening move is an account matter rather than a code edit: turn on 30-day retention for the workspace, or ask the Anthropic account team to confirm eligibility. Skipping it has a visible effect on the Claude API, where a Claude Fable 5.2 request from an organization or workspace without 30-day retention returns a 400 `invalid_request_error`. The step applies to organizations that ran Claude Opus 5 or Claude Opus 4.8 under legacy zero data retention, known as Legacy ZDR.